**How should my MCP App's `oncalltool` handler deal with a bad call from Claude?**

What if Claude sends the wrong tool name or a non-string argument to my view?

**Answer:** Check both yourself, because the handlers don't validate arguments. When a check fails, return text that explains the correct call. Otherwise update the view and confirm:

```ts
app.oncalltool = async ({ name, arguments: args }) => {
  if (name !== "add_item" || typeof args?.name !== "string") {
    return {
      content: [
        { type: "text", text: "Nothing was added. Call add_item with the item's name as a string." }
      ]
    };
  }
  const item = document.createElement("li");
  item.textContent = args.name;
  document.querySelector("#items")?.append(item);
  return { content: [{ type: "text", text: "Added " + args.name + "." }] };
};
```

This TypeScript expects `<ul id="items"></ul>` in the view's HTML and an `onlisttools` handler that defines `add_item`. App tools like this one aren't available in every organization or conversation.